In the runbook for an amateur football league's fixtures bot, one step still reads "someone clicks through the dashboard first." The developer, who deploys to Kubernetes, wonders whether the link between Claude and the league's private scheduling tools always has to begin by hand.

It doesn't. The link is an MCP tunnel on Claude Platform, which connects a workspace to private Model Context Protocol (MCP) servers, and the tunnel can be created in three ways. A person can create it in the Claude Console. A script can create it through the API. Or the Helm chart's setup hook can create one during install, which suits a Kubernetes deployment like this one.

Whichever route he takes, the stack also needs a way to authenticate to the Tunnels API. MCP tunnels are in research preview on the Claude API.